Viktor dispatched a background Claude Code session with the wrong instructions and wants it halted and gone from his list. He's also had a case where a session wouldn't respond to being stopped.

In agent view, the research-preview screen opened with `claude agents`, he selects the row and presses `Ctrl+X` to stop the session. Pressing `Ctrl+X` again within two seconds deletes it from the list. If he only meant to stop it, `Esc` dismisses the confirmation without deleting.

The second press deletes the session even when the stop attempt fails, for example because the background service isn't responding. In that case the confirmation stays active for another two seconds, and the delete ends the session's process itself.